Disk space on a fintech team's own build machines did not shrink after their platform engineer deleted a retired claude.ai project whose sessions had run there. A prototype dashboard that one session had published was still around too, and a colleague's laptop still held generated reports.

All three leftovers are expected. When the Compliance API's Delete project endpoint removes a project in the new projects experience, artifacts that the project's sessions published remain. Files that the sessions left on users' computers or on self-hosted runners remain as well.

What the call deletes is the project with its remote sessions (some can remain), its attachments and the memory Claude keeps for it. The engineer's runbook needs separate steps for published artifacts and for clearing files from laptops and runners. The endpoint is limited to Claude Enterprise organizations and requires `delete:compliance_user_data` on a Compliance Access Key.